The Schwab Advisor Services connector for Claude includes fourteen list tools, meaning tools whose names start with `schwab-as-list-`, as part of its read-only access to Schwab Advisor Center information. Four of them concern preferences and authorizations. The other ten, as named in the Claude marketplace listing, are these:

```
schwab-as-list-accounts
schwab-as-list-master-accounts
schwab-as-list-account-owners
schwab-as-list-profiles
schwab-as-list-balances
schwab-as-list-positions
schwab-as-list-rgl-transactions
schwab-as-list-alerts
schwab-as-list-alert-details
schwab-as-list-client-inquiries
```